**Effort message directly after a new `user` turn**

A per-message effort `system` message (Claude API beta, select models) takes effect at once when it follows a `user` turn that contains new input:

```json
[
  {"role": "user", "content": "List the three steps again."},
  {"role": "system", "content": [], "output_config": {"effort": "low"}}
]
```

In this order, Claude answers "List the three steps again." at `low` effort, with no wait for a later turn. The condition is new input, so a turn holding only `tool_result` blocks does not qualify.